# How to Migrate a Tool-Using Assistant to Claude 4.6 or Later

These steps apply to a multi-turn assistant built on the Claude API for an earlier model generation. The first two concern prompt wording, and the last two concern how the application handles its conversation.

**Step 1: Dial back the pressure.** Read the system prompt for sentences that exist only to make Claude work harder, such as demands for extra thoroughness or for more aggressive tool use. This is anti-laziness prompting. It helped older models, but Claude 4.6 models already act more proactively and might overtrigger when given the same push. Soften or trim those lines.

**Step 2: Say what good output looks like.** Put a concrete description of the desired behavior in the prompt. Current Claude models should be told exactly what you want the output to show, so write down the content and qualities that you would check for in a finished reply.

**Step 3: Replay assistant turns untouched.** After each API call, add the returned assistant turn to the end of the history with no alterations. That includes its thinking blocks, the parts of the turn containing Claude's thinking. The history should only grow at the end.

**Step 4: Change instructions without rewriting the past.** Your tuning from steps 1 and 2 belongs in the prompt that starts a conversation. Once a conversation is underway on a Claude model with preserved thinking, avoid rebuilding the system prompt or tools, revising earlier messages, or swapping old turns for summaries. Each such change invalidates the thinking blocks that follow and can lead to a 400 error. Use mid-conversation system messages and server-side context management for those needs.